UST is a global digital transformation company. It builds and runs technology for banks, telecoms, healthcare organizations, and manufacturers around the world. The UST case study on claude.com says the company works on its clients' hardest problems at the intersection of software and the physical world, and it gives three examples of that work: silicon validation, network operations, and claims processing.